Anthropic's financial services guide to building autonomous AI agents shows how to build secure, scalable agents using Claude, deployed through Amazon Bedrock's fully managed generative AI infrastructure. Its intended readers are financial institutions that want to move beyond AI experiments to production-scale deployments, ones that meet the compliance, security and performance standards the institution requires.